Self-hosted Managed Agents under Legacy ZDR is the only case in which Claude Managed Agents, a beta feature, qualifies for zero data retention (ZDR). Outside that case, Managed Agents is not eligible for ZDR. Its sessions are stateful resources, and each session's transcript persists until the developer deletes it. These terms apply to `/v1/agents`, `/v1/sessions` and `/v1/environments`.